The `mcp_servers` parameter of the Claude Messages API, part of the beta MCP connector, fits when a Model Context Protocol (MCP) server is remote, reachable by URL, and wanted only for its tools. The Anthropic SDK's client-side MCP helpers, which convert between MCP types and Claude API types, fit the other cases: local servers such as stdio servers, MCP prompts, MCP resources, or a need for more control over the connection.